# A conversation about whether a support bot needs Claude's tool search tool

Priya had a support bot on the Claude Messages API with six tools, and she asked Tomás whether she should add tool search, the feature that lets Claude look up deferred tool definitions instead of receiving them all up front.

"Not at six," Tomás said. "With fewer than 10 tools, standard tool calling fits better. The same goes if each request uses every tool you have, or if your definitions are tiny, under 100 tokens in total."

"We're adding billing and shipping integrations next quarter."

"Then look again, because a library that grows over time is itself a reason to adopt it. So is reaching 10 tools, passing 10k tokens of definitions, or seeing selection accuracy slip as tools pile up. Aggregating several MCP servers into 200+ tools is another. One of those is enough."

Priya asked whether she would then set `defer_loading: true` on everything.

"No. Pick the 3–5 tools the bot calls most frequently, perhaps order lookup and ticket creation, and leave those non-deferred. Deferring every tool, the search tool included, gets you a 400 error."

"Does our choice of model or cloud matter?"

"Every model supports it through the Messages API. It's on the Claude API, Amazon Bedrock, Claude Platform on AWS, Microsoft Foundry, and Claude Models on Google Cloud, both Anthropic managed and Google managed. Remember two exceptions. On Amazon Bedrock's `bedrock-runtime` you need InvokeModel, because Converse doesn't support it, and Managed Agents doesn't have it at all."